Three Compliance Access Keys calling the Security posture endpoint of the Compliance API can see different outcomes. One holds only `read:compliance_user_data` and is refused with a 403. Another holds only `read:compliance_org_data`, receives the results, and learns nothing about who attested. The third holds either `read:org_audit` or the pair `read:compliance_user_data` plus `read:compliance_org_data`. Only keys of that third kind can receive a filled `attested_by` object in a control's `attestation`.